**`discovery` mode and managed identity providers**

`discovery` mode, the default way for Anthropic to obtain an issuer's JWT signing keys in Claude Platform's Workload Identity Federation, works with most managed identity providers. EKS, GKE, Cloud Run, GitHub Actions and Entra ID support it. The mode has one precondition: the provider must serve a standard OIDC discovery document on the public internet, because Anthropic fetches that document to learn where the key set (JWKS) is published.